An architect's floor-plan editor is unusable at chat width, and its developer, Jonas, has been showing a "please enlarge this" message as a workaround. He would rather the editor never render in the conversation at all.

An MCP App view (one rendered instance of the app's UI in Claude) can list `fullscreen` without `inline` in the second argument of the MCP Apps SDK's `App` constructor:

```ts
{ availableDisplayModes: ["fullscreen"] }
```

On the web and in Claude Desktop, a card then appears in the conversation in place of the view. When the architect opens the view from the card, it opens in the side panel, or full screen where the panel can't open. When Claude calls the tool, Claude also tries to open the view in the side panel without a click. One caution applies: the view can stop running behind its card, and it starts from the app's HTML when it loads again.